Overdue follow-ups and future follow-ups each get their own list tool in a field sales entry of the Claude marketplace: `list_overdue_followups` and `list_future_followups`. The same entry names two tools concerning users, `find_user` and `get_user_profile`. All four belong to Badger Maps (Standard), the claude.com listing for Badger Maps, whose full set runs to 21 tools.